**`AskUserQuestionOutput` in the TypeScript Agent SDK**

`AskUserQuestionOutput` is the result type of the built-in `AskUserQuestion` tool, exported from `@anthropic-ai/claude-agent-sdk/sdk-tools`. It returns the questions that were asked together with the user's answers. Each entry in `questions` has a `question`, a `header`, a list of `options` and a `multiSelect` flag. `answers` is a map of strings, and three further fields are optional.

```typescript
type AskUserQuestionOutput = {
  questions: Array<{
    question: string;
    header: string;
    options: Array<{ label: string; description: string; preview?: string }>;
    multiSelect: boolean;
  }>;
  answers: Record<string, string>;
  response?: string;
  annotations?: Record<string, { preview?: string; notes?: string; unanswered?: "skipped" | "replied_in_chat" | "dismissed" }>;
  afkTimeoutMs?: number;
};
```